Early in a long run, Rosa's event-planning agent looked up the seating capacity of a dozen venues. Much later, after the conversation had been condensed, she asked about one venue's figure and Claude didn't have it. She wondered whether the older messages were still reachable somewhere.

For Claude, they are not. Her agent uses server-side compaction, a beta feature of the Claude API (header `compact-2026-09-04`) that replaces older messages with a much shorter summary Claude writes. Once the summary replaces those messages, Claude knows only what the summary says about them. If the summary leaves out a detail, Claude can't get it back.

Rosa's agent should resend anything from the old messages that it still needs. Here, that means including the capacity figure again in a later request. She should not edit it into the compaction block, because the API rejects a changed block.